**What the operator service account does on billed requests**

The operator service account is the developer's own identity for sending requests in Linked billing, a beta feature of the Claude API. After a customer has approved the developer's OAuth app, the back end sends that customer's billed requests as this account. The sender doesn't settle who pays. Each such request also carries the ID of the customer's user profile, the developer's record for that customer, and Anthropic reads the payer from that ID.